**Repeated or seemingly empty EFS notifications**

Several webhook events with distinct top-level `id` values can all stem from one Enterprise Frontier Safeguards (EFS) change on Claude Platform, so different IDs don't prove that different changes happened. A platform may also retrieve the customer's user profile after an event and find that `programs.efs` looks the same as before (C# and Go call the field `Programs.Efs`). Both behaviors are possible with the `user_profile.program_status_updated` event.